A Go developer is building a survey platform where customers design their own forms. His code generates a JSON schema for each form as a Go map and asks Claude to fill it from free-text answers. He would like the client library to prepare those maps before they are sent, and he can't find the function for it.

The feature in play is structured outputs, which make the Claude API's response follow a JSON schema supplied in the request. To have the Claude Go SDK transform a map schema, he passes it through `BetaJSONSchemaOutputFormat()`. That function is used on the beta API.

The other route places the `map[string]any` directly in the `Schema` field of `anthropic.JSONOutputFormatParam` and sends it with `client.Messages.New`. For a raw schema, he sets `additionalProperties` to `false` on every object and removes unsupported features, which return a 400 error.